**Q: Is there a step-by-step procedure for picking a Claude model?**

Claude Academy teaches a five-step method that you can follow with your own prompt:

1. Decide how accurate a model must be.
2. Score each model on the same cases.
3. Work out what one call costs.
4. Compare models by what each completed task costs.
5. Pick the model with the accuracy you need at the lowest cost.

A case is one input that your prompt will see plus the answer you expect back, and a completed task is a case that the model got right. The order matters: the accuracy requirement and the scores come first, and cost enters only at step 3.